**Our coding harness tells the model its token budget and how much remains. Surely that can only keep costs down on Claude Fable 5.2?**

That assumption is worth testing. When a harness displays a token budget for the task along with the amount left, the size of that number influences how much Claude Fable 5.2 spends. Anthropic tested coding tasks at the `high` and `xhigh` effort levels (effort controls how much the model thinks and how many tokens it uses) and found that taking a large budget out of the prompt lowered cost while performance stayed equivalent.

Run your own tasks with the budget text removed and compare cost and quality. The result concerns budget text in the prompt. The Claude API's task budgets, a beta feature, were outside that testing.